Market Opportunity is the eighth section of the Task 1 (Company Research) document in Anthropic's initiating-coverage skill, from the financial-services repository. It covers total addressable market (TAM) sizing and methodology, market growth projections, the company's serviceable market, market share opportunity, and penetration strategy. After the nine numbered sections, the document ends with a Data Sources section that lists all sources used, includes dates and URLs, and is organized by source type.